**Q: Can I work out everything a Zoom Windows SDK listener needs just by reading the SDK header?**

You can, and that is the method that the build-errors guide in the Zoom plugin for Claude recommends. It gives four steps:

1. Open the SDK header file, for example `meeting_service_interface.h`.
2. Search for the interface class, for example `class IMeetingServiceEvent`.
3. Look for all methods marked `= 0`, which are the pure virtual ones.
4. Implement every single one.

The guide illustrates what to look for with an abbreviated excerpt:

```cpp
class IMeetingServiceEvent {
public:
    virtual void onMeetingStatusChanged(...) = 0;  // Must implement!
    virtual void onMeetingStatisticsWarningNotification(...) = 0;  // Must implement!
    // ... etc
};
```

A missing implementation results in error C2259, "cannot instantiate abstract class".